**Q: There are a lot of checks in a model built with Anthropic's 3-statement-model skill. Is there one place that tells me whether everything passed, and what do I do if it didn't?**

The 3-statement-model skill, in Anthropic's financial-services repository, aggregates the status of every check category into a single master check. It displays "✓ ALL CHECKS PASS" when all of them pass and "✗ ERRORS DETECTED - REVIEW BELOW" when any one fails. For errors, the skill gives a five-step debug workflow:

1. Scroll to find the red-highlighted sections.
2. Identify which check category has failures.
3. Go to the tab the failing figures come from and investigate.
4. Fix the underlying issue.
5. Return to the Checks tab to verify the resolution.